To find the working directory of a task or Chat conversation that runs on the device in Claude Desktop on third-party (3P), start from the session's JSON file and read the beginning of its UUID. Next to `local_9f8e7d6c-5b4a-4c3d-9e1f-0a1b2c3d4e5f.json` is `9f8e7d6c/`, because new sessions take the UUID's first eight characters as the directory name unless that name is taken. Both the file and the directory are under `local-agent-mode-sessions/` in the app's application-data directory.